`client.messages().create_stream(params)` starts a streaming request in the Claude API Rust SDK. It is the streaming counterpart of `create()`: the response arrives as a sequence of events that the program can read while Claude is still generating. The method takes the request parameters, shown here as `params`, and the call is awaited to obtain the stream. Adding `accumulate()` ahead of the await makes the stream build the final message as well.

```rust
let mut stream = client.messages().create_stream(params).accumulate().await?;
while let Some(event) = stream.try_next().await? {
    if let Some(text) = event.text_delta() {
        print!("{text}");
    }
}
```